# Annotated session: a recipe-planning assistant on Claude Sonnet 5.5

This walkthrough follows one conversation in a chat app built on the Claude API, with adaptive thinking on.

**Setup.** The app runs Claude Sonnet 5.5 at `low` effort. Effort is the main control over how much the model thinks, and more of it means a longer wait before the reply begins. Chat and other latency-sensitive work therefore starts at `medium` or `low` rather than at `high`, the API default, and moves up only if quality requires it.

**Turn 1.** The user pastes a pantry list and writes, "Show me what you can do with this." An open-ended request like this can lead Claude Sonnet 5.5 to start building a presentation, report or video when only ideas were wanted. The user could ask for ideas outright, or the developer can cover the case in the system prompt:

```text
When the user asks for ideas, options, or a plan, give them that and stop. Don't start building or changing anything until they say to go ahead.
```

**Turn 6.** The user wants a catering schedule for 200 guests around two ovens. Ahead of this message, the app adds a per-message effort change to `high`. It leaves the top-level `effort` value alone, because editing that between requests invalidates the prompt cache, while the per-message change (a beta feature) preserves it.

**Turn 7.** Claude has answered, and the app adds a second change, back to `low`. Without it, `high` would stay in force for the rest of the conversation, since a change lasts until another replaces it.

**Constraint.** These switches depend on adaptive thinking. Had the app used `between_tools`, the setting that skips up-front thinking, they would have returned a 400 error.